**Compliance API deletes are permanent**

Compliance API delete endpoints, available to Claude Enterprise organizations, act permanently. Every successful delete is final, and there is no recovery window. Delete chat illustrates this: the claude.ai chat cannot be restored, and it stops appearing in list responses afterward. Permanent does not mean complete, however, since a delete does not always remove all related content.